Support staff at a subtitle-review tool for game studios need to explain what happens after a studio manager leaves the app to connect a paying account. One manager belongs to both a parent company and a subsidiary and asks which one will be charged.

The manager decides that on the approval page. In Linked billing, which is in beta as part of Claude Platform OAuth, the browser lands on `auth.claude.com`, where the customer signs in to Claude if needed, selects the organization to link, and approves. Whichever organization is selected is the one that pays.

The list contains only the organizations of the signed-in Claude account. If the subsidiary belongs to a different Claude account, it won't appear while the manager is signed in with the first one. Until the app is live, the approver must also set a spend cap for it.